Organization verification limits access to three of the 18 current recommended Claude models. The remaining 15, which are the Fable, Opus, Sonnet and Haiku models, show a plain Active status with no such note. The restricted three all belong to one family, Claude Mythos: version 5 (`claude-mythos-5`), version 5.1 (`claude-mythos-5-1`) and version 5.2 (`claude-mythos-5-2`). A developer outside a verified organization selects from the other four families.